Priyanka writes internal tooling at a logistics company. A colleague hands her the ID of one remote session with Claude and asks for a script that fetches the conversation from that session so the team can read it. She has the identifier but doesn't know which route to call.

The Claude Compliance API has an endpoint for this, named "Retrieve remote session messages". It uses the GET method:

```
GET /v1/compliance/apps/sessions/remote/{claude_remote_session_id}/messages
```

The part in braces, `claude_remote_session_id`, is a placeholder in the path, and Priyanka's script replaces it with the ID she was given. The call returns the transcript of that one remote session. Because the path identifies a single session, a script that has to cover five sessions calls the endpoint separately for each of the five IDs.